**Intro sentence before a late result on a thread**

*We use a message thread with async tools in the Claude Messages API. My continue request starts with "Here's the update you were waiting for," then the tool result. The ID is correct, yet I get ``unexpected `tool_use_id` found in `tool_result` blocks``.*

Check the order of your blocks. Your result is a late result, one that follows an earlier result of the same call, and the call itself lives in the thread instead of in your request's `messages`. In that situation, the late result has to come before any text in the continue request's first message. Move the `tool_result` block to the front and put your sentence after it.